Whether a participant in a Zoom Video SDK for Web session may send chat comes down to three cases: public and private messages are both allowed, only messages to everyone are allowed, or nothing can be sent. These correspond to `ChatPrivilege.All`, `ChatPrivilege.EveryonePublicly` and `ChatPrivilege.NoOne` from the `@zoom/videosdk` package. An app learns which case applies by calling `getPrivilege()` on the chat client.

```javascript
import { ChatPrivilege } from '@zoom/videosdk';

if (chatClient.getPrivilege() === ChatPrivilege.NoOne) {
  // Cannot send chat
}
```